Clangd LSP is a plugin in the Claude plugin marketplace, listed at claude.com/marketplace/plugins/clangd-lsp. It integrates clangd into Claude Code to provide intelligent C and C++ code assistance. The clangd program is the official LLVM/Clang language server, and the marketplace sums the plugin up in one line: "C/C++ language server (clangd) for code intelligence." The plugin does not replace a local copy of clangd, which has to be installed on the user's system.